A clamp to the resized dimensions guards rescaling code against Claude API points that fall slightly outside the image. Restrict x to the resized width and y to the resized height, meaning the size of the image Claude processed, and do it before rescaling. The mapped point then cannot land outside your original image. In Python, with `resized_w` and `resized_h` holding that size:

```python
x = min(max(x, 0), resized_w)
y = min(max(y, 0), resized_h)
rel_x, rel_y = x / resized_w, y / resized_h
```